`permission_policy: {type: "auto"}` selects the `auto` permission policy in Claude Managed Agents, which means a tool call can pause until the developer approves or rejects it. The application's loop over the session's event stream supplies that answer as a `user.tool_confirmation` event. If nobody is watching the run, the answer should be `deny`. Answering `allow` to every paused call is never correct. In this Ruby example `approve` is a method that the developer writes.

```ruby
if event.evaluated_permission == :ask
  client.beta.sessions.events.send_(
    session.id,
    events: [{
      type: "user.tool_confirmation",
      tool_use_id: event.id,
      result: approve(event) ? "allow" : "deny"
    }]
  )
end
```